**Six events in a Zoom Virtual Agent web integration**

Six event names are listed for Zoom Virtual Agent on the web. Four are single words that match the names of control calls: `open`, `close`, `show` and `hide`. The remaining two, written with underscores, are `engagement_started` and `engagement_ended`. The list comes from the virtual-agent skill in the Zoom plugin, a Claude plugin built by a partner, where it appears under the heading "Event Surface" on the web page about lifecycle and events.